A data manager tracking several draft studies wants to tell from one small file whether a protocol is finished. With the clinical-trial-protocol skill in Anthropic's healthcare plugin (anthropics/healthcare), that file is `waypoints/02_protocol_metadata.json`, which Step 5 updates on completion. It then includes:

```json
"protocol_version": "1.0 Draft",
"regulatory_pathway": "[IDE or IND]",
"protocol_status": "complete",
"final_protocol_file": "protocol_complete.md",
"step_2_status": "completed",
"step_3_status": "completed",
"step_4_status": "completed",
"step_5_status": "completed",
"sections_completed": [1, 2, 3, 4, 5, 6, 7, 8, 9, 10, 11, 12],
"sections_pending": []
```

IDE is the pathway for medical devices and IND the one for drugs. "Complete" here means assembled, not approved: the `notes` field marks the protocol as a draft for planning purposes that requires biostatistician review, clinical expert review, IRB (institutional review board) approval and FDA feedback.